For a family history app, the front-end developer wants one footnote component that shows a quote and a document name, whether the evidence comes from a typed memoir, a PDF or a list of census rows.

Citation objects from the Claude API's citations feature share four fields across all location types. `type` names the kind of location, `cited_text` is the passage, `document_index` says which document is cited (the first is 0), and `document_title` is its title. Only the start and end fields differ: character indices for `char_location`, page numbers for `page_location`, block indices for `content_block_location`. The shared part needs no branching, as in this Python function over a citation's JSON:

```python
def footnote(citation):
    number = citation["document_index"] + 1
    return f'[{number}] {citation["document_title"]}: "{citation["cited_text"]}"'
```

The `+ 1` turns the zero-based index into a reader-friendly number. The same function serves any active model, `claude-opus-5-6` included.